# Decision guide: what to ask after a Cowork briefing

Cowork, a workspace in Claude, has delivered a briefing drawn from Slack, Notion and a team dashboard. The follow-up to send depends on what you need next.

**A dashboard number worries you and you want its cause.** Ask Claude to go deeper on that alert. Cowork pulls the related threads, tasks and history so that you understand what is driving the figure. If the briefing flagged a 15% fall in pipeline velocity, for instance, you could request the full #sales thread, any related tasks, and what has been said about the slipping deals.

**Someone is waiting for your answer.** Ask for a draft reply and state the points you want to make. Cowork composes it using what it knows about the topic, namely the history of the thread, related tasks and your current priorities.

**One subject keeps appearing in different places.** Ask Claude to surface every mention of that project, person or issue across your sources. A prompt of this kind reads: "What else has been said about headcount planning? Pull from Slack, Notion, and anything on the dashboard related to hiring or team size."

**You are unsure whether to open a new conversation.** Keep going in the one that produced the briefing. The original request set up the context there, which lets later prompts refine or extend the briefing without querying everything over again.